**Is the Anthropic Java SDK tied to OkHttp?**

*I thought `AnthropicClient` required OkHttp, since the examples I've seen build it with `AnthropicOkHttpClient`. Which artifact holds which class?*

`AnthropicClient` itself works with any HTTP client. It lives in `anthropic-java-core`, the artifact that contains the core SDK logic and does not depend on OkHttp. That artifact exposes `AnthropicClient`, `AnthropicClientAsync` and their implementation classes, all of which can work with whichever HTTP client you choose.

The OkHttp dependency is found in `anthropic-java-client-okhttp`, which exposes `AnthropicOkHttpClient` and `AnthropicOkHttpClientAsync`. If you installed `anthropic-java`, you see all of these classes together, because that artifact depends on both of the others and exposes their APIs.